**The `REMINDER` string**

`REMINDER` holds the words sent to Claude in Anthropic's Python example of nudging an agent that has gone quiet during tool calls. It becomes the `content` of a turn-scoped system message, a beta Claude API message type (`mid-conversation-system-clear-at-2026-08-21`) whose instruction lasts until the next user message. The string tells Claude that the user has been waiting, asks for a short statement of the current activity, and directs it to carry on.

```python
REMINDER = (
    "The user hasn't heard from you in a while: "
    "say in a few words what you're doing, then continue."
)
```